An engineer at an online furniture retailer is about to attach Terraform's saved record of the company's Claude Platform organization to a widely read internal ticket. He searches it for passwords and keys, finds none, and concludes that it reveals nothing of interest.

His search result is correct for organization resources managed with the Anthropic Terraform provider (beta): their Terraform state holds no secrets. The file is still revealing, because it shows which people and which service accounts are able to act in the organization.

State includes the layout of workspaces and service accounts along with federation issuers and rules. When the `anthropic_organization_user` or `anthropic_organization_users` data source is in use, it also lists members' names, emails, and roles. Attaching the file would show every ticket reader who and what has access, so he should decide on that basis. If the same state covers Managed Agents resources, it also holds agent system prompts.